**Correlating request latency across hosts**

When request latency has to be correlated across different hosts, an application built on the Claude Agent SDK for TypeScript can draw on data in the success result message. Release 0.3.216 extended that message with two fields for this purpose. Neither is guaranteed to be present, since both were declared optional. Their names are `request_sent_wall_ms` and `user_message_uuid`.